A candle maker's developer wrote a custom tool that stamps today's date at the top of every file in the agent's notes folder, hidden files included. Since then, new scent recipes never reach later sessions.

The tool altered `.anthropic-memory-store`. On self-hosted Claude Managed Agents (beta), every memory store directory contains this marker file, which links the directory to its store. When the marker is altered or missing and the directory still holds files, the worker does not sync that directory. It also leaves the directory on disk when it finishes with the session.

Change the tool so that it skips the marker, and keep any cleanup command away from it as well. A directory left behind has a further cost: the worker fails a work item if anything already exists at the store's path.